**Rotated the bearer token on my Anthropic vault credential, Terraform sees no change. Why?**

Terraform never stores `auth.static_bearer.token_wo` for the `anthropic_beta_vault_credential` resource, because the argument is write-only. With no saved value, Terraform cannot tell that you edited the token. The companion argument `token_wo_version` exists for this case. It is a Number that you can set to any value, and you change it whenever `token_wo` changes. That change makes the Anthropic Terraform provider send the configured `token_wo` to the API in place. The version number itself is not sent to the API. If the block previously had `token_wo_version = 1`, a rotation could look like this, with the new token in `token_wo`:

```terraform
static_bearer = {
  token_wo         = "bearer_exampletoken"
  token_wo_version = 2
  mcp_server_url   = "https://example-server.modelcontextprotocol.io/sse"
}
```